If the key used for the Claude API is a personal or service account key scoped to the organization, the key alone is not everything the request should carry: the workspace ID goes along with it. The Anthropic C# SDK has an option for selecting the workspace on a per-request basis. On the request, the ID travels in a header named `anthropic-workspace-id`.